Letting teams reason, collaborate and act from a single, connected interface was the stated aim of a Claude connector marked as coming soon on January 26, 2026. It was meant to bring enterprise context to Claude with Agentforce 360. Anthropic named it after the nine tools already usable as interactive connectors (MCP Apps) in Claude, and the upcoming entry was Salesforce.